A support-desk product has a Claude Managed Agents agent saved with its model requests pinned to the US through `inference_geo`. For difficult tickets, the developer raises the effort level for one session by overriding `model` at session creation:

```json
{"id": "claude-opus-5-6", "effort": "high"}
```

She expects the geography to stay as it was, since she only touched effort. In fact this override drops it. A per-session `model` override replaces the agent's `model` object in full, so one that omits `inference_geo` clears the agent's pin for that session.

An `inference_geo` placed inside the override is applied, which makes the fix a matter of repeating the pin:

```json
{"id": "claude-opus-5-6", "effort": "high", "inference_geo": "us"}
```

The same mechanism lets a session use the other accepted value, `"global"`, provided the workspace's `allowed_inference_geos` allowlist permits it. The decision has to be right at creation, because the pin can't change mid-session.